**Matching the wrong-organization message across platforms**

Error-handling code that looks only for the words `this organization` will miss a case when it runs against Amazon Bedrock or Claude Models on Google Cloud (Google managed). There, a fallback credit retry (a beta feature that redeems a refusal's token on another Claude model) reports the mismatch with a different ending:

```text
fallback_credit_token: does not belong to this account
```

Only the last words change. The response is still a 400 `invalid_request_error`, and the repair is still to authenticate the retry with the same credentials as the request that was refused.